**Is a folder name a firm boundary for search?**

A cycling results tracker should draw on the race coverage of a large sports publisher. Its developer enters `example.com/cycling` as the only permitted search location, sees it accepted, and assumes it is as firm a fence as a site name.

Acceptance and strictness are separate matters. In Claude Managed Agents, a `web_search` entry in `allowed_domains` or `blocked_domains` may carry a path suffix, but the search provider matches that suffix as a URL pattern, not as a strict host rule. Plain hostnames are the better choice. If the publisher serves races from a subdomain, list that host in the toolset's `configs`:

```python
{"name": "web_search", "allowed_domains": ["cycling.example.com"]}
```

That entry matches the host and its subdomains, without covering `example.com`. A plain hostname also works for `web_fetch`, which rejects paths.